Tomás writes code at a logistics firm whose employment contract gives the firm rights to what he creates. He asks his manager what would have to be true before he could honestly sign the terms for Anthropic's playground repository.

Section 4 (Legal Entitlement) of the claude-code-playground Individual Contributor License Agreement (CLA) v2.2 has the signer represent that they are legally entitled to grant the agreement's license. Where an employer has rights to intellectual property that includes the contributions, the signer represents one of three things: they have received permission to make contributions on behalf of that employer, the employer has waived such rights for contributions to Anthropic, PBC, or the employer has executed a separate Corporate CLA with Anthropic, PBC. Tomás would need any one of these. The README says outside contributions are not accepted yet.